Setting `ANTHROPIC_PROFILE` makes the Anthropic SDK load the configuration profile of that name from `<config_dir>/configs/<name>.json`, where `<config_dir>` is the configuration directory. The variable ranks above the Workload Identity Federation environment variables, so the named profile takes precedence when both are present. If no such profile exists, the SDK reports an error and does not move on to the next credential source.

```bash
export ANTHROPIC_PROFILE="staging-profile"
# loads <config_dir>/configs/staging-profile.json
```